# Pull request: replace the fallback middleware in the report generator

## Why

The report generator now enables Resumable Messages (beta, header `resumption-2026-10-08`) through the Claude SDK, so that long turns can pause and continue with a resumption token. Its calls began failing because the SDK's fallback middleware returns an error for a request that enables Resumable Messages. Automatic resuming, where the SDK continues paused turns itself, doesn't work with that middleware either.

## What changes

- The fallback middleware is removed from requests that enable `resumption`.
- Those requests rely on server-side fallback, the recommended option where it is available.
- Usage logging reads `usage.iterations` as well as `usage`.

## Behavior reviewers should know

Under automatic resuming, a turn's first request is the only one that can fall back on the server. Requests that resume the turn can't.

The logging change exists because the returned `usage` is the total of the turn, but if more than one model served the turn it covers the last model only. `usage.iterations` covers every model involved.

## Not covered by automatic resuming

Three code paths get no automatic resuming after this change:

1. The token counting call that estimates prompt size.
2. The nightly job on the Message Batches API.
3. The follow-up endpoint, which sets `thread` directly (`Thread` in the C# and Go SDKs) instead of using the thread helper.

Paused turns in the nightly job and the follow-up endpoint are resumed by our own code, which this pull request leaves as it is.